Center managers with a rough program idea can develop it into a well-structured proposal without corporate services involvement at the ideation stage. Custom Claude skills make this possible at YMCA South Australia, supporting a review of financials and a check on organizational alignment as the manager works independently. The Claude case study on the nonprofit describes the use case as emerging and calls it structured site autonomy.